**I have an older Python setup and an old copy of the anthropic package. Will that run the Claude latency optimization cookbook?**

Only if it meets the minimum versions. The Claude Cookbook notebook "Latency Optimization on the Claude API" needs Python 3.11 or later and version 2.2.0 or later of the `anthropic` package, which is the Python SDK for the Claude API. It also uses `matplotlib`, `numpy`, and `python-dotenv`, and you need an Anthropic API key to call the API.

This notebook cell installs or upgrades all four packages:

```python
%pip install --upgrade "anthropic>=2.2.0" matplotlib numpy python-dotenv
```

You also need the cookbook's own folder from the cookbooks repo, which holds the tasks, logged runs, and mock data that the notebook reads.